**`worktreePath` and `worktreeBranch` (Agent tool, Python Agent SDK)**

`worktreePath` and `worktreeBranch` are optional keys on the `completed` variant of the built-in `Agent` tool's output. `worktreePath` tells you where a subagent's isolated worktree is, and it is present when Claude Code kept that worktree. `worktreeBranch` names the worktree's branch, provided Claude Code created the worktree with git. Each key is omitted when it doesn't apply, so read them defensively from the `UserMessage.tool_use_result` value.

```python
def worktree_info(result: dict):
    if result["status"] == "completed":
        return result.get("worktreePath"), result.get("worktreeBranch")
```